**A colleague told me that Crunched's founders credit Anthropic with helping them turn the product into a general-purpose spreadsheet assistant. Did they say that?**

No, the credit ran toward specificity. Michael Sakowski, co-founder of Crunched, said in Anthropic's case study on the company: "Anthropic allowed us to be more specific in the workflows we tailor to, delivering higher time savings." Crunched is an AI Excel analyst built on Claude, and the case study contrasts it with generalist AI tools, describing it as purpose-built for the top 1% of Excel power users in investment banking, private equity and consulting. As an example of such a workflow, Sakowski named building business case projections across all three financial statements for private companies, based on Crunched's own research and uploaded investment presentations.